# How the Compliance API validates a request

The Claude Compliance API checks headers and query parameters strictly. A failed check produces HTTP 400 with `error.type` set to `invalid_request_error`, and the message identifies what to correct before resending.

**The version header.** Two messages concern `anthropic-version`:

```text
anthropic-version: header is required
anthropic-version: "2026-10" is not a valid version
```

The first appears when the header is absent, and only some endpoints send it, the Security posture endpoint among them. The second comes from every endpoint when the value is empty or is not an available version, and it quotes the value received. Both are resolved by setting `anthropic-version` to an available API version on every request.

**Parameter names.** A query parameter that the endpoint does not define is rejected, not ignored. The message names it. When the name is a near miss, such as brackets where a dot belongs or an omitted `[]` suffix, the message also proposes the defined name:

```text
Unknown query parameter: 'created_at[gte]'. Did you mean 'created_at.gte'?
```

**Parameter values.** A correctly named parameter can still carry a bad value. These messages open with the parameter name, add the element's position for an array parameter, and end with the constraint that failed:

```text
created_at.gte: Input should be a valid datetime or date, invalid character in year
activity_types[].0: Input is not one of the permitted values.
limit: Input should be less than or equal to 1000
```

The first line reports a date that could not be parsed, and the second reports an unsupported activity type. In the third, the number is the maximum of the endpoint that was called. Each list endpoint has its own `limit` range, so 1000 is not a platform-wide ceiling.